**A fix for a chatty model that outlived its purpose**

Prompts accumulate workarounds. One common workaround dates from earlier Claude models, some of which reported often as they worked: teams told the model to save everything for the end. Carried over to Claude Fable 5.1, that instruction holds back the running commentary that users rely on to follow a long agent task. Search the system prompt for wording such as "hold all findings for the final response" and delete it first. New instructions about updates should go in only after these narration-suppressing lines are gone.